By default, the report-builder skill in Anthropic's Small Business plugin renders its report page as a visual artifact, meaning an HTML page in the house style. The three findings open the page in their own panel. Each headline metric is a stat tile, with its comparison as the context line. Grouped rows, such as by location, product or rep, form a table with right-aligned tabular-nums. A metric measured versus target carries a status pill: good when on target, warn when slipping, critical when missed. Sources marked "n/a" go in one quiet footer line.